Serverless time caps are often measured in seconds, while `/api/chat` remains open for an entire turn. For that reason, duration matters more than runtime when choosing a host for the Chat SDK × Claude Managed Agents quickstart. A single long-lived process started with `npm start` and `HOST=0.0.0.0` keeps streams held as long as needed, though `HOST` should change only after the demo `getUser` is replaced. Elsewhere, any platform able to host Hono works: serve the page statically and mount `deployedApi()`, since all `/api` routes form one platform-neutral Hono app, `src/app.ts`.